**What counts as a tag in Tres Finance ERP rules**

A `tags` filter in the Tres Finance rule engine treats two kinds of value as equivalent. One kind is assigned by users as custom activity labels, read from `tx.customActivityLabel.labelValue`. The other is assigned by the system as classification activities, read from `tx.classification.activity`, with INTERNAL TRANSFER and STAKING REWARDS as examples. When both are present, the user's custom label takes priority. This account comes from the `tres-erp-rule-suggestions` skill in the TRES Finance plugin for Claude Code.